A startup founder is building a booking site where each customer connects their own Zoom account from a laptop or phone. For apps built for other users or accounts, on a device that has a browser, the `zoom-oauth` skill in the Zoom plugin for Claude (anthropics/knowledge-work-plugins) recommends User Authorization. It takes a General app and the grant type `authorization_code`. The industry calls it the Authorization Code Grant, or three-legged OAuth, because user, client and server all take part.

The user grants permission, Zoom redirects back with a code, and the app exchanges it:

```bash
POST https://zoom.us/oauth/token?grant_type=authorization_code&code={CODE}&redirect_uri={REDIRECT_URI}

Headers:
Authorization: Basic {Base64(ClientID:ClientSecret)}
```

One condition matters for his planned mobile version. A public client, one that cannot keep secrets such as a mobile app or SPA, adds PKCE (Proof Key for Code Exchange) to this flow.